**How to turn on Code Review in Claude Code**

Code Review is a Claude Code feature that examines pull requests for bugs. It has been generally available for Claude Team and Enterprise plans since Anthropic's announcement on October 15, 2026. An admin does the setup, and developers have nothing to configure.

**Steps for the admin**

1. Enable Code Review in the Claude Code settings.
2. Install the GitHub App.
3. Select the repositories that reviews should run on.

**Choosing a review level**

Admins also pick how thorough the review is, and they make that choice for each repository. Three levels exist:

- **Quick**
- **Standard**, which is the default
- **Deep**

Anthropic's stated purpose for the levels is that routine codebases get a quick pass while the most critical ones get a deep review. Because the setting is per repository, one organization can use different levels side by side. An admin might, for example, set a routine repository to Quick, set the most critical one to Deep, and leave the others at Standard. Anthropic says that every level delivers high-quality reviews.

**What developers do**

After the admin has enabled the feature, reviews run automatically on new pull requests. A developer opens a pull request in one of the selected repositories and Code Review runs on it, with no configuration needed on the developer's side.